**Getting strategic guidance from a stronger model mid-generation**

A model executing a computer-use task can ask a more capable model, Opus by default, for strategic guidance in the middle of generating. Whether the gain in quality is worth the added cost and latency has to be tested per workload, since the README of Anthropic's computer-use-best-practices quickstart does not recommend it generally. One way to switch it on is an environment variable:

```bash
CU_ENABLE_ADVISOR_TOOL=true
```

Setting `enable_advisor_tool = true` in `config.toml` does the same. The feature is marked experimental and is called the advisor tool.